A food-truck locator app wonders whether a six-month-old access record still reads the way it did originally, but its scheduled check looks back only about a week. Kept exports close that gap. Access Transparency events exported from the Compliance API's Activity Feed have two later uses with the transparency log (beta). Passing them to `axt-verify events FILE` proves, at any later date, that those copies remain committed under the log's current checkpoint, its latest signed commitment to all entries. That command never re-reads the feed, though, so it cannot show that the feed now serves an old event differently or omits it. For that, re-export the same range from the Activity Feed and compare it against the kept copy. The re-export itself can also be run through `axt-verify events FILE`.